Amara, a freelance web developer, wants Claude Code to open with the smooth, flicker-free display from the first moment, without typing a slash command and waiting for a relaunch.

An environment variable does this. Setting `CLAUDE_CODE_NO_FLICKER` before starting the Claude Code CLI enables fullscreen rendering, the research preview that draws on the terminal's alternate screen buffer:

```bash
CLAUDE_CODE_NO_FLICKER=1 claude
```

The variable doesn't lock her in. With it set in her shell, Amara can still run `/tui default` to switch to the classic renderer.

Two conditions rank above the variable when Claude Code picks its starting renderer. `CLAUDE_CODE_DISABLE_ALTERNATE_SCREEN=1` starts it in classic, and screen reader mode uses classic everywhere except attached background sessions.